**Does `getCallHistory` in the Zoom plugin's phone example throw away the original row data once it has pulled out the IDs?**

It keeps it. In the Phone API Service Pattern example from the Zoom plugin in Anthropic's knowledge-work-plugins repository, `getCallHistory` maps every row to an object with three properties, and one of them, `raw`, holds the original row:

```javascript
return (data.call_history || data.call_logs || []).map((row) => ({
  callHistoryUuid: row.call_history_uuid || row.id,
  callId: row.call_id,
  raw: row,
}));
```

Here `data` is the parsed response from Zoom's `call_history` endpoint. The `callHistoryUuid` property comes from `row.call_history_uuid` and falls back to `row.id`, while `callId` comes from `row.call_id`. Any other field remains reachable through `raw`.